Priya maintains a payments service and wants her own JavaScript to run whenever Claude is about to use a tool in Claude Code. She has a file of loose functions but no idea how Claude Code would find or call them.

A Claude Code mod does this job. A mod is a plugin whose `hooks/hooks.json` has a `modules` key pointing to a code file, called the hooks module, such as `hooks/register.js`. That file exports a `register` function. Claude Code calls it when the mod loads and passes in a function named `on`. Every call to `on` registers one hook, meaning an event handler, for the event it names:

```javascript
export function register(on) {
  on('tool.call', async ($, e, next) => {
    return next(e)
  })
}
```

Priya puts her logic inside the hook. Claude Code loads `.js` and `.ts` files directly, so she needs no build step. Mods require Claude Code v2.1.287 or later.